An on-call engineer, Hana, gets a report that a nightly report generator quit with a paused message as its last output. That puzzles her, because the tool runner in the Anthropic Python SDK (`client.beta.messages.tool_runner()`, which automatically calls `@beta_tool` functions) normally answers a `pause_turn` stop reason by sending the turn back unchanged so the server can resume it.

The explanation is on the client. A teammate added `BetaAutoResumeMiddleware`, the SDK's middleware for resuming a turn automatically. With that middleware on the client, the tool runner has an additional stopping point: it stops at a `pause_turn` that reached the middleware's limits. Hana's code should therefore inspect the final message's `stop_reason` and handle `pause_turn` as a possible last value, instead of assuming that a finished loop always means a finished turn.